**Assertions in Agent Skill evals**

Assertions are verifiable statements about what an Agent Skill's output should contain or achieve, such as "Both axes are labeled" for a chart. They serve as the detailed pass/fail checks of an eval test case. The time to write them is after the first round of outputs, not before: until the skill has run, you often don't know what "good" looks like. A new test case starts with only a prompt, an expected output and any input files.